**Approval means we can accept the EFS terms, doesn't it?**

Not always. Read the exact status on your Enterprise Frontier Safeguards (EFS, in beta) application page:

- **Approved** with **Finish setup**: continue to Finish setup.
- **Setup isn't open for this organization yet**: you're approved, but this particular organization can't accept the terms. Click **Contact support**.
- **You're approved** with **Set up organizations**: the EFS terms aren't open to your company. Click **Contact support** about EFS. Where Legacy zero data retention (Legacy ZDR) applies, you can still get the data retention exemption during Finish setup, which allows supported Covered Models (models that require data retention) under Legacy ZDR.

Even in the first case, EFS isn't on until you accept the terms and set up a workspace.